**Worked example: a platform team plans its MCP Tunnels rollout**

A platform team runs two MCP servers in its private network and wants Claude to use them through MCP Tunnels, which is in private beta. The team lead first goes through the four prerequisites.

1. *A deployment target.* The options are a Kubernetes cluster for Helm or a VM with Docker and Docker Compose. The team has a cluster.
2. *An Anthropic API token for the Tunnels API.* One engineer takes on generating it.
3. *Outbound network access.* Another engineer reviews the egress rules.
4. *MCP servers that the gateway can reach.* Both servers must be reachable from the MCP Gateway, the Anthropic-provided component that routes Claude's requests.

The lead then sorts the security duties, which are shared. Three belong to Anthropic: making sure that only Anthropic can access tunnels, validating the team's CA (certificate authority) certificate before connecting to its gateway, and making sure that Claude sends requests only to tunnels the team's organization owns.

The remaining duties become the team's tasks:

- Follow Anthropic's MCP Tunnels guidance, including any later guidance.
- Secure the tunnel token and the TLS private keys.
- Configure both MCP servers to use OAuth authentication as described in the MCP spec.
- Restrict access to the gateway hosts and MCP servers to appropriate personnel.
- Notify Anthropic if the team suspects that the system has been compromised.

With owners assigned, an engineer starts the Helm deployment at its first step, downloading the chart's default values file:

```shell
helm show values \
oci://us-docker.pkg.dev/anthropic-public-registry/charts/mcp-tunnel \
--version 0.1.0 > values.yaml
```

The comments in `values.yaml` explain each field, and she reads them before editing anything.